The signing role and the session's role are the two IAM roles involved in Claude Managed Agents on Amazon Bedrock (beta). The first supplies the AWS credentials that sign your requests. The second is the identity a session runs as, set by the agent's `execution_identity` unless the session names another role. Their permission needs differ. Claude Managed Agents defines `bedrock:` IAM actions of its own, and AWS's guide to Claude Managed Agents lists the permissions required by each of the two roles.